**We pin `anthropic-version`, so Claude API responses are frozen and my strict parser can reject anything unfamiliar. Right?**

No. Pinning the `anthropic-version` header preserves existing input and output parameters, but the API can still change within that version. Anthropic may:

- add optional inputs
- add values to the output
- change the conditions for specific error types
- add new variants to enum-like output values, meaning values drawn from a set of named options, such as streaming event types

A parser that fails on an unknown output value, or a stream handler that throws on an event type it hasn't seen, can therefore break even though your header never changed. Give that code a fallback branch for unrecognized values, and don't assume the trigger for a particular error type is fixed.